An engineer at a construction firm has Claude write cost estimates as spreadsheets. Her script reads each draft, compares it with a checklist, sends a "please fix these" message, and repeats until she is happy or gives up.

Claude Managed Agents (beta) builds this cycle in as an outcome. An outcome moves a session from conversation to work. She states what "done" looks like in a rubric, a Markdown list of gradeable criteria, and sends it in a `user.define_outcome` event. The harness then runs an iterate -> grade -> revise loop on the artifact.

Three things can stop the loop: the estimate meets the rubric, the loop hits `max_iterations`, or it is interrupted. Her checklist becomes the rubric, and the harness takes over the repetition that her script managed.